A pricing specialist hears that the simple quotes she builds every day may be automated, and she wonders what her week would be filled with instead. World Wide Technology (WWT) has described how that shift went for its sales operations advisors, who own quoting. Greg Schloemann, VP in WWT's AI Transformation Office, said in Anthropic's case study: "Claude is starting to change how our Sales Ops team spends its time." He explained that the initial launch automates routine quotes, "which frees our advisors to focus on the complex, high-value work that needs a human touch, and to spend more time supporting our sellers and customers." Advisors still review the result. In WWT's pilot on a few programs, Claude automations had a routine quote ready for an advisor's review in about 5 minutes, compared with 20 to 30 minutes of manual assembly.